**Subject check: the two forms (Claude Tag gateway)**

The subject check confirms that an identity token belongs to your organization, and every Claude Tag gateway (a service you run in front of your internal systems) must implement it, because all organizations' tokens come from the same issuer. The strongest form accepts only an explicit list of your own agents' full subjects, when your use case allows it; an agent is Claude's identity in one Slack channel. The minimum form rejects any token whose `sub` doesn't start with your **Subject prefix**, `wimse://identity.anthropic.com/org/<your organization ID>/agent/`, or pins `iss` and `tenant` together.